**Q: A colleague told me Anthropic's discernment-nudge skill is proven to make teams check AI output better. True?**

"Proven" overstates it. The discernment-nudge skill detects complex tasks and has Claude suggest further validation. The Anthropic Education Report "How people check Claude's work" (dated 2026-09-10) said Anthropic had tested the skill with a few enterprises, and it called the resulting evidence directional. That evidence suggested that adding pauses to a workflow increases discernment, meaning people's checking of AI output for accuracy and relevance. The report listed intervention studies measuring the skill's impact on organizations as planned future work. If you are pitching the skill internally, describe the result as an early, encouraging signal from a small number of companies.